**How do I kill Claude Desktop when it refuses to close?**

*The app won't quit. I use a Mac at home and a Windows PC at work, so steps for both would help.*

On macOS, press Cmd+Q first. If Claude Desktop doesn't respond to that, bring up Force Quit with Cmd+Option+Esc, select Claude in the list, and click **Force Quit**.

Windows takes a different route: press Ctrl+Shift+Esc to open Task Manager, find the Claude process, and end it.